**Can I get a project's custom prompt and a link to open it?**

*I'd like to show each project's title, its summary, whatever instructions were set for it, and ideally a clickable link. Does the Claude Compliance API return all that?*

It does, through `GET /v1/compliance/apps/projects/{project_id}`. The title is in `name`, the summary in `description`, and the project's custom instructions or prompt in `instructions`. The link is `href`, a URL for viewing the project in claude.ai.

```json
"name": "Q3 Product Launch",
"description": "Planning and research for the Q3 launch",
"instructions": "Focus on concise, actionable answers.",
"href": "https://claude.ai/project/3c9d2e1f-7a6b-4c58-9d3e-2f1a7b6c5d48"
```

Be aware that `href` can be null, so render the link only when a value is present.